**Restarting `npm run dev` in the Chat SDK × Managed Agents quickstart**

`npm run dev` starts the local server of Anthropic's Chat SDK × Managed Agents research analyst, and restarting it costs nothing, because the app's state lives in the Managed Agents sessions API. The sidebar and all transcripts return. One case differs: a turn that is in flight during the restart. The response that the server was holding open dies with the process, so the browser reports a network error. The session still completes that turn server-side, and its replies are visible after reopening the chat from the sidebar.

```
npm run dev
```